A grant writer who codes a little wants a reusable assistant defined once, with its instructions and tools attached, rather than describing it anew for every job.

In Claude Managed Agents that definition is an agent, a versioned object created once. The launch-your-agent reference shows two ways: a `POST /v1/agents` request with a JSON body, or the `ant` CLI:

```bash
ant beta:agents create --name "..." --model '{id: claude-opus-5-5}' \
  --system "..." --tool '{type: agent_toolset_20260401}'
```

Only `name` and `model` are required. The other fields are `system`, `tools`, `mcp_servers`, `skills`, `multiagent`, `description` and `metadata`.

She should save two values from the response, the `id` and the `version`, which starts at 1. The id identifies the agent in later calls, and the version can be passed as a guard when the agent is updated.